Speculative prompt caching, which warms the Claude API prompt cache while a user is typing, suits cases where the large context is available before the question is. The Claude Cookbook example of May 15, 2025 shows such a case with SQLite's b-tree implementation. It downloads two source files, `btree.h` and `btree.c`, which together come to about 150k tokens, and prepares them as context before the user asks "What is the purpose of the BtShared structure?"